`strictKnownMarketplaces` and `blockedMarketplaces`, the allow list and block list for plugin marketplaces in a Claude organization's managed settings, have two gaps. They don't re-check existing marketplaces, so any added before the lists were set stay until someone removes them. They also don't check uploaded plugins. To stop users from uploading plugin files, turn off User-created skills on the "Policy" tab of Organization settings > Plugins & skills.